Why do the carefully ordered error branches in a gardening-advice chatbot stay silent when a streamed Claude answer breaks off? The Python developer has one branch for `anthropic.RateLimitError` and one for `anthropic.EnforcedSpendLimitReachedError`, and the exception passes both.

Those branches match one HTTP status and one error code's class. An error that happens after a Claude API stream has started arrives as an error event, a message inside the stream. Its HTTP status is either the stream's 200 or missing, so neither kind of branch catches it. The Python SDK raises it as the general `anthropic.APIStatusError`.

The chatbot should catch that class around the loop that reads the stream and inspect the error's `error.type`, exposed in Python as `e.type`, with a test such as `e.type == "overloaded_error"`. The existing branches remain useful for requests that fail before the stream starts.